Sofia's team at an online travel agency is retiring an old interface module in favor of a new one. To plan the switch, she wants to hand Claude Code both versions at once and ask what differs.

The file comparison pattern in the command-development skill of Anthropic's plugin-dev plugin is meant for diff analysis and migration planning. The slash command body references two file arguments in one line:

```markdown
Compare @$1 with @$2...
```

`$1` and `$2` are the first and second arguments typed after the command name, and the `@` prefix is the file reference syntax. The skill's `/compare-files` example, stored at `.claude/commands/compare-files.md`, uses the same line with `argument-hint: [file1] [file2]` and is run like this:

```
> /compare-files src/old-api.ts src/new-api.ts
```

Sofia passes the old module first and the new one second, then lists the migration questions she wants answered in the body.